**The `usage` object on a Claude API reply**

`usage` carries the token counts of a Claude API reply. Its fields include `input_tokens`, `output_tokens`, and two for prompt caching, which reuses an already processed prompt prefix: `cache_creation_input_tokens` counts cache writes and `cache_read_input_tokens` counts cache reads. The Claude Cookbook's latency optimization notebook reads both cache fields with `or 0` in the Python SDK, so an empty value counts as zero.

```python
usage = message.usage
counts = {
    "input_tokens": usage.input_tokens,
    "cache_write": usage.cache_creation_input_tokens or 0,
    "cache_read": usage.cache_read_input_tokens or 0,
    "output_tokens": usage.output_tokens,
}
```